# Decision guide: which actions does a Zoom Contact Center resource support?

Resources in the Zoom Contact Center API do not all offer the same actions. This guide sorts four of them by the operations listed in the endpoint inventory of the Zoom plugin for Claude. Operation IDs follow each call in parentheses.

**If the resource is a skill,** the full set is available. List with GET `/contact_center/skills` (`listSkills`) or create with POST (`skillCreate`). With a skill ID, use `/contact_center/skills/{skillId}` and choose GET (`getSkill`), PATCH (`skillNameUpdate`) or DELETE (`skillDelete`).

**If the resource is a team,** the same five actions exist. GET and POST on `/contact_center/teams` list and create teams (`listTeams`, `CreateTeam`). For one team, `/contact_center/teams/{teamId}` offers GET (`getTeamDetail`), PATCH (`Updateateam`) and DELETE (`deleteTeam`).

**If the resource is a variable log,** plan for listing, reading and deleting only, since the inventory shows no create or update operation. Variable logs are not under the variables path. Use GET `/contact_center/variable_logs` (`listVariableLogs`) for the list, and GET or DELETE `/contact_center/variable_logs/{variableLogId}` (`getVariableLog`, `deleteVariableLog`) for one log.

**If the resource is a user's recordings,** the path is `/contact_center/users/{userId}/recordings`. GET lists the recordings (`listUserRecordings`) and DELETE deletes them (`deleteUserRecordings`).

**If the question is which queues a user has,** call GET `/contact_center/users/{userId}/queues` (`listUserQueues`). To change the user's opt-in state, a different path applies: PATCH `/contact_center/users/{userId}/opt_in_out_queues` (`BatchOptInOrOutUserQueues`) batch opts the user in or out of queues.